**Making sure a half-finished Claude reply never gets saved**

*Chatty question from a blogging-tool author:* So my app streams article drafts from Claude through the Anthropic PHP SDK and stores them afterward. I always believed that a loop exiting normally means the draft is whole. True?

*Answer:* Don't rely on that. A stream can end before the message is finished. `MessageAccumulator`, which you feed every event with `accumulate($event)`, can tell you whether that happened. Put this guard after the loop and ahead of the line that fetches the message:

```php
if (!$accumulator->isComplete()) {
    throw new RuntimeException('The stream ended early');
}

$message = $accumulator->message();
```

With that order, the exception fires before your storage code ever sees a partial draft.